`max_tokens` and `timeout` apply to each request, not to the whole turn, when the Anthropic Ruby SDK's `BetaAutoResumeMiddleware` is in use. That beta middleware sends extra requests to finish a turn that stopped early. A request that reaches `timeout` is not resumed, so raise it for long turns. The `timeout` is 10 minutes by default, unless the request is a stream that has started.